**Q: Does PR Steward come with a default spending cap?**

No. PR Steward has no spend limit of its own until your organization sets one. PR Steward is the Claude Ship agent that works on failing checks, merge conflicts and review feedback on pull requests, and like the other Claude Ship agent it is billed on tokens through usage credits, separately from the plan's included usage. Turning off usage credits doesn't stop an agent that's on, so an organization that wants a cap on PR Steward has to set the limit itself.